**I assumed Fable 5.2 would be rated slower than Opus 5.5 since it costs more. Is that how Anthropic ranks them?**

It isn't. In Anthropic's November 12, 2026 model comparison, Claude Opus 5.5 and Claude Fable 5.2 carried the same relative speed rating, Moderate. Claude Sonnet 5.5 was rated Fast, and Claude Haiku 5.5 was rated Fastest. Price does matter in a different way for subscribers. On Pro, Max, Ultra, and Team plans, higher-priced models use a person's limits faster, so working in Opus 5.5 draws down a plan's usage limits more quickly than working in the lower-priced Sonnet 5.5 or Haiku 5.5.